Suppose a request sends two settings for a Slack channel, and one of them is rejected. The acceptable setting is not saved either, so it has to be sent again once the problem is fixed. Workspace requests follow the same rule. No partial save happens on a rejected setting in the Claude Tag API (beta, for Claude Enterprise organizations only).